Context, the knowledge a company holds, is a more durable problem than workflows, in the account given by Anthropic's customer case study on Atlassian. Both are problems Atlassian wants to keep solving for customers. What Atlassian built to solve the context problem is a connected map of the billions of objects across a customer's apps, called Teamwork Graph.